Tomás builds an internal dashboard for a publishing group that has several Claude organizations. He wrote a loop to fetch "the next page" of security checks, and his table shows a green cell wherever a check isn't reported as failing.

Both choices are mistakes with the Compliance API's security posture endpoint, `GET /v1/compliance/organizations/{organization_id}/security_posture`. All controls arrive in one `controls` list, which is never empty and is not paginated, so one request is enough. A control can also have no entry at all, for example when it is about a feature that the organization cannot have. A missing control is not a pass, so his dashboard needs a separate label for it. In Python, with `posture` holding the parsed JSON response:

```python
by_id = {c["id"]: c for c in posture["controls"]}
control = by_id.get(control_id)
cell = control["rating"] if control else "no entry"
```